**Q: A colleague told me the takeaways on the S&P Global deal flow slide are capped at five and each is a single sentence. Is that how the skill is written?**

Yes. The funding-digest skill, from S&P Global's plugin in the anthropics/financial-services repository, tells Claude to distill the most important signals into 3–5 concise, bullet-style key takeaways. It calls them the centerpiece of the single-slide PowerPoint, and says each should be one sentence, punchy and data-backed. One of the skill's illustrative examples reads: "Down-round activity ticked up: 2 of 6 late-stage rounds priced below prior valuations." A down round is one priced below the company's earlier valuation.